Project and project tag reporting in the Usage and Cost Analytics API (beta, Claude Enterprise only) suits four jobs. It supports charging the work in claude.ai projects back to a cost center, a client-matter number, or another code stored as a project tag, which is a label on the project. It shows which projects cost the most. It supplies the numbers for a single project or a single code. It also lets a developer load each project's usage and cost into the organization's own systems.